Arguments typed after the service name in `docker compose run --rm setup` override that service's `command` (the `init` arguments) and leave its `entrypoint` in place. MCP tunnels on Claude Platform (research preview) rely on this behavior for server certificate renewal when programmatic access is turned on. The line below ends up running `/setup renew-cert --output=dir:/data`, and the subcommand doing the renewal is `renew-cert`.

```bash
docker compose run --rm setup renew-cert --output=dir:/data
```